When a user has to be taken out of a workspace, the Anthropic Rust SDK sends `DELETE /v1/organizations/workspaces/{workspace_id}/members/{user_id}` and the awaited call yields `MemberRemoveResponse`; that is `remove(MemberRemoveParams)`. The same path serves two other needs, each answered with `BetaWorkspaceMember`: looking the member up is a `GET` through `retrieve(MemberRetrieveParams)`, and changing the member is a `POST` through `update(MemberUpdateParams)`. These beta methods belong to `client.beta().organization().workspaces().members()`.

```rust
// remove_params: MemberRemoveParams -> MemberRemoveResponse
client.beta().organization().workspaces().members().remove(remove_params).await
```